**The sandboxed shell on Windows and PC-wide proxy policy**

The sandboxed shell in Claude Desktop on 3P, where the agent's task commands execute, follows only the user's own proxy settings on Windows. If a policy sets the proxy for the whole PC, the shell uses that proxy only when it is pinned from managed configuration. Pinning is done with the `egressProxyUrl` or `egressProxyPacUrl` key and requires Claude Desktop 1.44121.1 or later; earlier releases ignore both keys.